# Reading the Helm log command for a Claude Enterprise MCP tunnel, piece by piece

In Claude Enterprise, the tunnel client of an MCP tunnel stack can reach Anthropic through your network's HTTP forward proxy, which is separate from the stack's own proxy, `mcp-proxy`. Once that forward proxy is set up on a Helm install, two commands verify the result:

```bash
kubectl -n mcp-tunnel get pods -l app.kubernetes.io/component=gateway
kubectl -n mcp-tunnel logs -l app.kubernetes.io/component=gateway -c tunnel-client --prefix --tail=-1 |
  grep -E "relay authenticated|at capacity"
```

**`mcp-tunnel`.** This value follows the install name. If your install was given another name, put that name here in both commands.

**`-l app.kubernetes.io/component=gateway`.** The label picks out the pods to inspect. In the output of the first command, every one of these pods must show `2/2` in the `READY` column. Pod readiness is a requirement of its own on Helm, alongside whatever the log says.

**`-c tunnel-client`.** The second command reads the log of the `tunnel-client` container in those pods.

**`relay authenticated`.** The tunnel client's log contains this text when Anthropic has accepted the connect token, one of the tunnel's tokens. It is the positive signal of the search, and the matching lines must list your route names.

**`at capacity`.** This half of the pattern looks for something that must be absent. A single match means that the output differs from a passing result.

The pattern joins both phrases so that one pass over the log answers two questions: are my route names on the authenticated lines, and is the log free of capacity lines? The log passes only when both answers are yes, and the same rule and the same `grep` filter hold for Docker Compose installs.